On a Team or Enterprise plan, the first setup step belongs to an Owner, who goes to claude.ai/admin-settings/claude-science (**Organization settings > Claude Science**) and switches the feature on. After that, you visit claude.ai/science and turn it on yourself. This is how Claude Science in Claude is enabled. It replaces the installation on macOS, Windows, or Linux that the old Claude Science desktop app, which has closed, required.